**As in-house employment counsel, can I treat the claude-for-legal worker-classification output as a replacement for outside counsel on a borderline engagement?**

The skill says no. The `worker-classification` skill in Anthropic's claude-for-legal employment-legal plugin states that it does not substitute for outside counsel on close calls. It names three situations that "should always get a human review before the engagement starts": strict-test jurisdictions, contested prongs and prior-audit situations. A contested prong is a part of a classification test that is disputed in case law and sensitive to the facts. In any of those three cases, the review belongs before the worker begins.